Marguerite runs a university lab whose students share analysis code on GitHub. She wants the shortest possible setup that lets a student call on Claude from a comment, and she is unsure what instructions she has to write in advance.

She needs none. Claude Code Action (anthropics/claude-code-action) has a tag mode, also called Interactive Mode, that responds to `@claude` mentions, so the workflow step carries only the API key under `with:`:

```yaml
- uses: anthropics/claude-code-action@v1
  with:
    anthropic_api_key: ${{ secrets.ANTHROPIC_API_KEY }}
    # No prompt needed - responds to @claude mentions
```

Leaving out `prompt` matters, because supplying one would make the action run in agent mode, the automation mode, instead. The example comes from the project's experimental features documentation, which states that experimental features are unstable, unsupported for production use, and may change or be removed at any time.